**Q: I think I found a bug in the Claude Cookbook's MongoDB Atlas fraud-review agent: there's an `escalate` tool, but it has no entry in `HANDLERS`. Should I add one?**

Leave it out, because the omission is deliberate. In this Python example for Claude Managed Agents, `HANDLERS` maps custom tools to the host-side handlers that run in the notebook process, and it covers only the five data tools. The `escalate` tool takes a different route: the gate loop, which dispatches the agent's tool calls, sends it to the human resolver instead of a handler. That routing is how the agent pauses for a person on risky transactions.